**Wait, `max_tokens: 0` on the Claude Messages API is a real thing? What do I get back, and what do I pay?**

It's real, and it's called a pre-warming request. Replaying your previous request with `max_tokens` set to 0 renews the lifetime of the prompt cache entry and returns no output. The charge is little more than the cache read, whose price differs by model.

Anthropic's tests confirmed that it refreshed an existing cache entry on Claude Fable 5.1, Claude Opus 5.5, Claude Sonnet 5.5 and Claude Haiku 5.5. It isn't accepted for every request: `thinking.type: "enabled"`, structured outputs, a forced tool choice, or the top-level `compaction` parameter each cause a rejection.